**Bria AI: marketplace reference entry**

Bria AI is a plugin in the Claude marketplace on claude.com. Its listing is at https://claude.com/marketplace/plugins/bria-ai, under the marketplace's plugins path, and it carries the label "Anthropic verified". The listing also has a "Plugin source" entry, with the text "View source" beside it.

| Detail | Value |
|---|---|
| Name | Bria AI |
| Type of listing | Plugin |
| Where it is listed | Claude marketplace on claude.com |
| Label shown | "Anthropic verified" |
| Address | https://claude.com/marketplace/plugins/bria-ai |